**Q: `ant apply` refuses my deployment as though someone changed it. Nobody did. What's going on?**

Check your version of the Anthropic CLI first:

```sh
ant --version
```

Some versions older than 2.18.0 read the `async_tools` field in the deployment's API response as an edit, so they refuse a Claude Managed Agents deployment that nobody touched. The fix is to update `ant` to 2.18.0 or later. On Linux, WSL and macOS, running the install script again upgrades it:

```sh
curl -fsSL https://platform.claude.com/install/ant.sh | sh
```

If you are already on 2.18.0 or later, look for a different cause: those versions refuse a deployment that was paused or unpaused since its last apply, including a pause made by the server after a failed run.